Agentic cases, meaning eval items that ask an agent to diagnose or fix something, follow a rule that Claude Platform's eval health checklist calls "symptom, not investigation." The author checks how much of the detective work the prompt hands over. A prompt that already quotes the log line, names the failing test or points at the file measures whether the model can read a hint, not whether it can find one. The case should state only what a user would plausibly report and leave the agent to fetch everything else.